**Translation table: from manual Claude Console chores to Admin API calls in Python**

Administrators of a Claude Console organization can replace hand work in the Console with the Admin API. Each row pairs a chore with its Python SDK call, where `client` is `anthropic.Anthropic()`.

| Chore | Call |
| --- | --- |
| Invite a person | `client.organization.invites.create(email="user@example.com", role="developer")` |
| Review invites | `client.organization.invites.list(limit=10)` |
| Delete an invite | `client.organization.invites.delete("invite_...")` |
| See who belongs | `client.organization.users.list(limit=10)` |
| Change an organization role | `client.organization.users.update("user_...", role="developer")` |
| Remove a member | `client.organization.users.remove("user_...")` |
| See a workspace's active keys | `client.organization.api_keys.list(limit=10, status="active", workspace_id="wrkspc_...")` |
| Switch a key off | `client.organization.api_keys.update("apikey_...", status="inactive")` |

**Notes on invites.** The created invite carries its `status` and `expires_at`. Inviting counts as a sensitive action, so by default a Claude Console organization takes only an access token with the `org:admin` scope for it, and an Admin API key is not accepted. The invite list is broader than a to-do list of unanswered invitations: pending, accepted and expired invites all appear, each with `id`, `email` and `status`.

**Notes on members.** Listed members have `id`, `email` and `role`, and the remove call answers with an object holding the removed member's `id`. Send role changes and removals with an access token in `ANTHROPIC_AUTH_TOKEN` while `ANTHROPIC_API_KEY` is unset. Claude Enterprise organizations follow the User management samples for inviting and changing members.

**Notes on keys.** Each listed key includes `id`, `name` and `status`. Because the list call in the table filters by `workspace_id`, it leaves out keys scoped to the organization. The update call also accepts `name`, which renames the key.